A procurement specialist has a fixed list of questions to answer about each new software supplier. The steps are clear, yet the work slips because the initial research takes effort to begin. He wants help without handing over the verdict.

Jamf built a software vendor review skill, a reusable guided workflow, in Claude Cowork for that problem. According to Jamf software engineer Nick Benyo, the review is a structured set of 12 questions with clear steps, but the startup cost of manually researching a vendor's capabilities meant reviews were often late. The skill researches the vendor, drafts answers and walks the reviewer through each one for approval. Benyo told Anthropic, "The human is still making the decisions. Cowork just makes sure the process doesn’t stall or come back with the wrong data."